**Stating what invoked a web search or web fetch**

A tool invocation in Claude's beta Messages API can come directly from the model or be generated by a server-side tool. Three objects express the origin: `BetaDirectCaller` (type `direct`), `BetaServerToolCaller` (type `code_execution_20250825`) and `BetaServerToolCaller20260120` (type `code_execution_20260120`). The last two include a `tool_id` string. On `web_fetch_tool_result` and `web_search_tool_result` input blocks, any one of them can be supplied, or left out entirely, through the optional field named `caller`.

```json
"caller": {
  "type": "code_execution_20250825",
  "tool_id": "srvtoolu_abc123"
}
```